`./scripts/initial-setup.sh` is the initial setup script for people who contribute to the Claude Agent SDK for Python, whose repository is anthropics/claude-agent-sdk-python. Running it installs git hooks. Specifically, it adds a pre-push hook, a check that git runs before a push goes out, and that hook runs lint checks matching the project's CI workflow.

```bash
./scripts/initial-setup.sh
```